**Claude says it built my spreadsheet with the `xlsx` skill, which is great, but I can't find the file anywhere on my machine. Where did it go?**

It is in the execution container. When an Agent Skill runs on the Claude Messages API, the files it generates (`.xlsx`, `.pptx` and so on) are written inside that container, and the response carries a file ID for each one.

Take the ID from the response and pass it to the Files API. With the Python SDK:

```python
client.files.download(file_id)
```

Over raw HTTP, the equivalent request is `GET /v1/files/{id}/content`. If the request produced several files, download each using its own ID.